Nadia administers Claude for Government for a municipal court system. She wants a mail rule that puts outage notices and news about changes into one folder so that she stops missing them, but she doesn't know what such messages look like or where they come from.

Anthropic sends Claude for Government administrators email about two things: service incidents and product updates. The sender name on these messages is **Claude for Government**, and they come from the same address that sends emailed sign-in links. Nadia can open a sign-in link message she received earlier and copy its sender address into her rule. Because both kinds of mail share that address, a rule based on it will catch sign-in links as well.